A news-monitoring app shows a live progress bar while an agent digests a day's articles. To keep it fresh, the backend fetches the session, lists its threads and lists every thread's events once a second. The digest is a workflow run in Claude Managed Agents (beta), a program written by the agent that runs many agents in session threads.

That loop spends a shared allowance. Client requests that retrieve or list the session, its threads and their events all count toward the read limit for Managed Agents endpoints, a limit that the organization already has. The developer should replace the polling and follow the run on the session's event stream, where events such as `workflow_run.phase_started`, `workflow_run.phase_ended` and `workflow_run.status_ended` report progress and completion.